`schedule.upcoming_runs_at` is the field on a Claude Managed Agents scheduled deployment (beta header `managed-agents-2026-04-01`) that lists the next fire times of its cron schedule. The timestamps reflect the configured schedule exactly, but they do not promise the moment of execution. The platform applies jitter, a delay that distributes load, of up to 15% of the interval between runs. That jitter has a floor of 5 seconds and a cap of 9 minutes. For an hourly deployment, this means a firing can come as much as 9 minutes after the listed time, so a downstream deadline should not assume that timestamp.